An office assistant has to add three slides to a deck that a colleague started, and she wants the new titles and paragraphs to use the same lettering as the rest. The colleague's note says only that the deck follows Desert Rose, a theme from the theme-factory skill in Anthropic's GitHub repository anthropics/skills.

The answer is in the typography part of the theme's file, `skills/theme-factory/themes/desert-rose.md`, which names one font for each kind of text:

- Headers: FreeSans Bold
- Body text: FreeSans

Both entries carry the FreeSans name, and the bold version is the one given to headers. To match the existing deck, the assistant sets each new slide title in FreeSans Bold and each paragraph in FreeSans. Those are the only two fonts that the Desert Rose theme lists.